**A conversation about `tool_choice` on Claude Sonnet 5.6**

Two developers are looking at a Claude API request for an internal search assistant that runs on Claude Sonnet 5.6.

**Priya:** I want every answer grounded in `search_database`, so I set `tool_choice` to `{"type": "tool", "name": "search_database"}`, which means Claude must use that tool. I got a 400.

**Marek:** That's forced tool use. `{"type": "any"}`, which requires at least one tool of Claude's choosing, counts as well. Sonnet 5.6 refuses both, and so do Claude Sonnet 5.5, Claude Opus 5.5 and 5.6, Claude Fable 5.1 and 5.2, and Claude Mythos 5.1 and 5.2.

**Priya:** Is the whole parameter unusable, then? My summary step sends `{"type": "none"}` so that Claude can't touch tools.

**Marek:** Leave that step alone. The restriction doesn't reach `none` or `auto`. For the search step, send `{"type": "auto"}` and say what you expect in the prompt, along the lines of "Use the search_database tool to answer".

**Priya:** And if Claude answers without searching?

**Marek:** It can, because `auto` leaves the decision to Claude. Your code has to confirm that a call was made and retry when none was.

**Priya:** I had also planned on `any` plus `strict: true` for clean arguments.

**Marek:** That pairing only applies on models that support forced tool use. Keep `strict` on the tool and use it with `auto`:

```json
{
  "name": "search_database",
  "description": "Call this when the user asks about internal records",
  "strict": true,
  "input_schema": {
    "type": "object",
    "properties": {
      "query": {"type": "string", "description": "Search terms"}
    },
    "required": ["query"]
  }
}
```

**Priya:** What does that guarantee?

**Marek:** The arguments stay valid against the schema when `stop_reason` is `tool_use`. It doesn't make the call happen.